**What an `mcpServers` entry tells Claude for Desktop**

An entry under `mcpServers` in `claude_desktop_config.json` gives Claude for Desktop two pieces of information about a Model Context Protocol (MCP) server. The entry's key is the server's name, and `command` together with `args` says how to launch it. The entry below, for the tutorial's C# server on macOS or Linux, declares a server named "weather" that is launched with `dotnet run --project /ABSOLUTE/PATH/TO/PROJECT --no-build`.

```json
"weather": {
  "command": "dotnet",
  "args": ["run", "--project", "/ABSOLUTE/PATH/TO/PROJECT", "--no-build"]
}
```